# The Data retention and Compliance pages on Claude Platform on AWS

In the Claude Console for Claude Platform on AWS, encryption keys and HIPAA settings share the Data retention page, `platform.claude.com/data-controls/retention`. The Compliance API switch has a page of its own.

The dropdown menu at the top of the Data retention page controls what you see. With **Organization** selected, an **Encryption keys** section appears, and someone with the Admin role registers AWS KMS keys there. Attaching a key is a separate step: choose the workspace in the same dropdown menu, then pick the registered key under **Encryption key**.

The **HIPAA compliance** card on that page needs the Admin role and is for organizations with an active private offer. Enabling HIPAA readiness is permanent for the organization, and an administrator can't disable it. The **Compliance** page, where the Compliance API is turned on, is also limited to the Admin role.

These features differ in how they are authorized. IAM actions apply where the Console reads and writes through the AWS gateway, and requests that reach Anthropic directly bypass IAM action checks. **Encryption keys** goes through the gateway. **HIPAA compliance** does not. **Compliance** goes direct, except for its **Compliance API** toggle.

The rest of the Console divides the same way. Files, Skills, Batches, Sessions, Environments, Credential vaults, Memory stores, and Webhooks use the gateway, as do Workspaces (spend limits excluded) and Agents (the **Observability** tab excluded). Usage, Cost, Logs, and Spend limits go direct, along with Rate limits (other than the **Request higher limits** button) and Agents overview (other than the list of agents).